The `max_content_tokens` parameter sets a token limit on content brought in by the Claude API's web fetch tool. It guards against accidentally retrieving something large enough to use up an excessive number of tokens. Because web fetch is billed only through the tokens its content occupies, this limit acts as a cost control. Choose the value to fit your use case and budget: an average webpage is about 2,500 tokens, while a large documentation page is about 25,000.